A backend engineer added a code-review plugin (a bundle of skills, commands, connectors, and agents) at claude.ai, then opened a terminal and found none of its skills in Claude Code.

One step remains. A plugin added to a Claude account downloads into Claude Code as a synced plugin the next time he starts a session signed in to that same account. To load it, he runs this in that session:

```
/reload-plugins
```

Starting Claude Code again loads it as well.

The sync runs in one direction only. Last week he installed a different plugin from the Claude Code command line, and that one won't show up in his claude.ai account, because command-line installs aren't added there. A plugin he wants in both places belongs on his account.